**Successor to Claude Haiku 3: is it Haiku 3.5?**

*Our ticket tagger was built on Claude Haiku 3. I figured I'd step up one version at a time to keep the change small.*

Skip that step, because Claude Haiku 3.5 is also retired on the Claude API. The recommended replacement for Claude Haiku 3 (`claude-3-haiku-20240307`) is `claude-haiku-4-5-20251001`. Anthropic deprecated Claude Haiku 3 on February 19, 2026 and retired it on the Claude API on April 20, 2026. Retired models are no longer available, and the Messages API answers requests for them with a 404 `not_found_error`. Point the tagger at `claude-haiku-4-5-20251001`, then run a sample of real tickets through it to measure how it performs on your task.